**Q: What are my login choices for Subtotal: For Shoppers? I'd like to know whether the email sign-in is required or whether my store login will do.**

There are two ways in. Users of Subtotal: For Shoppers, the Claude marketplace plugin for asking about your own retail purchases, sign in to Subtotal with their email. You can instead sign in with a retail account, so the email sign-in is not the only route. The retail sign-in carries two limits: the access is read-only, and it covers that one store. Someone who signs in with a Walmart account, for example, gets read-only access to Walmart alone.